**Tagging a job from a Google Cloud project**

Oyelaran administers cloud accounts for an agricultural analytics firm that uses Claude Models on Google Cloud (Anthropic managed). A teammate asks him how to add a note to a job in their self-hosted environment, and neither of them knows which address to call or which token to send.

They need Update Work Item, the beta endpoint that merges changes into the metadata of a work item, one unit of work in a self-hosted environment. On this platform the call uses Google Cloud credentials instead of a Claude API key. The URL on `claude.googleapis.com` contains the project and the workspace ID, and the bearer token comes from `gcloud auth application-default print-access-token`:

```bash
curl https://claude.googleapis.com/v1/projects/$ANTHROPIC_GOOGLE_CLOUD_PROJECT/locations/global/workspaces/$ANTHROPIC_GOOGLE_CLOUD_WORKSPACE_ID/invoke/v1/environments/$ENVIRONMENT_ID/work/$WORK_ID \
    -H 'Content-Type: application/json' \
    -H 'anthropic-version: 2026-10-21' \
    -H 'anthropic-beta: managed-agents-2026-04-01' \
    -H "Authorization: Bearer $(gcloud auth application-default print-access-token)" \
    -d '{"metadata": {"foo": "string"}}'
```